To see every client matter at once, along with which one is in use, a practitioner needs an overview table. In Anthropic's claude-for-legal repository, the ai-governance-legal plugin builds one with six columns: Slug (the matter's short folder name), Client, Matter type, Status, Opened and Active. Status comes from the front-matter or opening lines of each file matching `matters/*/matter.md`. An asterisk, `*`, flags the active matter, and closed matters found in `_archived/*` get their own heading, "Archived". The instructions that have Claude produce this table belong to the `list` subcommand of the matter-workspace skill.